Freelancers and consultants who want Claude to work with their client records, proposals, contracts, tracked hours and invoices can find a plugin for that in the Claude marketplace. The plugin is Bonsai, and its page is claude.com/marketplace/plugins/bonsai. The five areas named in its one-line summary are CRM (customer relationship management), proposals, contracts, time tracking and invoices.